**Q: If a platform lists Claude's fast mode as stable, that means every fast-capable model works there, right?**

No. The stable label describes the platform, while support is decided model by model. Fast mode, which delivers up to 2.5x higher output tokens per second, is stable on four platforms:

* Claude API
* Claude Models on Google Cloud (Anthropic managed)
* Claude Models on Google Cloud (Google managed)
* Microsoft Foundry

Claude Opus 5.6 shows why the distinction matters: it has fast mode on the two Google Cloud offerings. Claude Opus 5 has it only as a research preview. Before setting the speed, confirm that your chosen model has fast mode on the platform you deploy to, and find out whether it needs the `fast-mode-2026-02-01` beta header. On Microsoft Foundry you use a `-fast` model deployment and omit `speed`.